A developer building a travel-booking agent on the Claude API wants Claude to remember, after each flight search, to check the traveler's budget. Her loop adds a reminder to the conversation and strips it out before the next call. Cache reads have dropped since she shipped it.

Prompt caching matches the exact prefix of a request, so removing the reminder edits the history, and the cache misses from that spot onward. On Claude Fable 5.2, Claude Mythos 5.2, Claude Fable 5.1, Claude Mythos 5.1, Claude Opus 5.6, Claude Opus 5.5, Claude Sonnet 5.6, Claude Sonnet 5.5 and Claude Haiku 5.5, the deletion also invalidates every later thinking block.

She should stop deleting. With the beta `mid-conversation-system-clear-at-2026-08-21`, she can send the reminder as a `role: "system"` message carrying `clear_at: "next_user_message"`. It renders for one turn and then stays in the transcript, cleared.